# How to escalate when the Security posture endpoint stops serving an organization

Use these steps if you run the daily comparison between the Security posture endpoint and the attestation activities that your SIEM stores from the Compliance API Activity Feed. They apply to an organization that returned a 200 earlier and now returns a 404 on several runs in a row.

1. **Raise it with a person once.** Later 404s in the same streak need no new request.
2. **Ask about the page first.** Find someone with access to the Security posture page and send a question such as: "Our daily check now gets a 404 for this organization. Was the Security posture page turned off for it?"
3. **If the answer is no, contact your Anthropic representative.** Deletion of the organization is one possible cause. Another is that your access, Security posture, or the endpoint ended for it.
4. **Clear the open items.** Resolve the organization's unresolved mismatches and its placeholders, the records that stand in for what one source lacks. No review is needed, and this step is the same for every cause.
5. **Leave the organization in the call list.** The job keeps calling it, and a new 200 reopens what step 4 resolved.

A return to 200 restores the comparison, though the comparison has a limit even then. When the response leaves out an attestation on an automatic control, the check has no means of noticing that your store lacks the matching activity. At most you see `status` `failed`, which resembles the result of the automatic check, and often there is no sign at all.